The Scandit SDK plugin, according to its Claude marketplace listing, offers AI agent skills that provide three kinds of help: product selection, documentation and implementation guides. The listing applies that help to three capture areas, which are barcode scanning, ID capture and smart label capture. All of these skills serve the integration of the Scandit Data Capture SDK.